An open-source maintainer wants Claude to handle four chores on her issue tracker. For a small action space, under about 15 operations, the `build-mcp-server` skill in the mcp-server-dev plugin recommends Pattern A: one MCP tool per action, each with a tight description and schema. Its example:

```
create_issue    — Create a new issue. Params: title, body, labels[]
update_issue    — Update an existing issue. Params: id, title?, body?, state?
search_issues   — Search issues by query string. Params: query, limit?
add_comment     — Add a comment to an issue. Params: issue_id, body
```

The skill's reasoning is that Claude reads the tool list once and knows exactly what is possible, with no discovery round-trips, and each schema validates inputs precisely. The pattern is especially good for MCP apps, servers that show interactive widgets in chat, because each widget binds naturally to one tool.